**Q: I got an `s3_mount_error` with `path` set to null. I assumed that error always points at one broken mount, so is this a bug in Managed Agents on Bedrock?**

It is expected behavior. In the beta Claude Managed Agents API on Amazon Bedrock, `s3_mount_error` covers two situations. It is the general error for a mount that failed when no more specific type, such as `s3_access_denied_error` or `s3_not_found_error`, describes the cause. It can also be sent with a null `path` when the sandbox is not ready in time, so a null value may point to slow sandbox startup. In both situations the error arrives in a `session.error` event, and tools cannot run in the sandbox until it has started successfully.